At a ten-person travel booking startup, one generalist writes the public posts, the check-ins with existing customers and the weekly note to staff. He would like a starting setting for each. Tribe AI's Brand Voice plugin for Claude Cowork provides them in its Tone-by-Context Matrix, which combines formality, energy and technical depth by content type. Social media is Low-Medium formality, High energy and Low technical depth, with the principle "Brevity and personality". Customer success is Medium formality, Warm energy (empathetic and supportive) and Medium technical depth, with the principle "Empathy and competence". Internal comms are Low formality and Medium energy, with technical depth that varies, under the principle "Authentic, less polished". The staff note is the one case of the three where the matrix leaves the level of detail open.